Program staff at a refugee resettlement agency have been installing add-ons in the Claude Desktop app on their own, and Noor, an Owner on the Claude account, wants only approved ones in use. The control for this is the desktop extension allowlist, found under Organization settings > Connectors > Desktop. Anthropic's nonprofit guidance for Team and Enterprise plans is to turn it on if staff use the Claude Desktop app.

The order is simple: Noor turns on the allowlist, then adds the extensions she approves. Timing needs more care. Anything installed before the allowlist is turned on is removed and has to be reinstalled. She should pick a quiet time, so she skips the week of the big grant deadline and makes the change on a slow Friday.